**Q: Am I right that the Financial Datasets plugin for Claude has a separate tool for each of the three main financial statements?**

You are. The Claude marketplace listing for Financial Datasets shows one tool named for the balance sheet, one for the income statement and one for the cash flow statement. Three more tools belong in the same area of statements and metrics, making six:

```
get_balance_sheet
get_income_statement
get_cash_flow_statement
get_segmented_financials
get_financial_metrics
get_financial_metrics_snapshot
```

The two metrics tools have similar names, but `get_financial_metrics` and `get_financial_metrics_snapshot` are listed as distinct entries. Financial statements and metrics are among the data types that the plugin's listing names for researching companies and markets.